A startup's operations lead uses Okta for company logins. Claude Desktop's browser sign-in comes back to a different local port on each attempt, while Okta requires an exact match with the registered address.

Claude Desktop on 3P solves this with `redirectPort`, an integer in the `inferenceIdpOidc` identity-provider object (since version 2.7032.0). It fixes the loopback port for the sign-in redirect; left unset, the app uses a free port each time. He picks a port, sets it, and registers `http://127.0.0.1:<port>/callback` in Okta with the same number. An Entra ID deployment leaves `redirectPort` unset, because Entra ID accepts any loopback port.

The neighboring attribute `redirectHost` takes `127.0.0.1` or `localhost`. He would choose `localhost` only if the provider's registered redirect URI specifies it, in the form `http://localhost:<port>/callback`.